`baton-doctor` is a skill in the Baton plugin, which gives Claude Code persistent memory through four local hooks. The skill checks that those hooks actually run on the machine, which goes further than confirming that Baton is installed, and it shows when each hook last ran. One situation it is meant for is a user asking whether Baton is working.